A submission to the Army Corps of Engineers that opens by addressing the Department of Veterans Affairs shows one hazard of recycled proposal text, a leftover agency name. The other two are a stale number and a passage that answers an earlier requirement instead of the present one. Heavy reuse remains the recommendation, provided each borrowed paragraph is checked against the requirement and recipient at hand before being kept. Both the made-up example and the advice appear in grant-rfp-writer, a skill in Anthropic's small-business plugin.